**When a proxy answers with a web page**

Raw HTML markup in a Claude Code error was how versions before v2.1.281 reported an untitled error page from a proxy, load balancer or gateway; for a titled page, those versions left out the status code. From v2.1.281, the status code is shown in both cases, followed by the page's title or, for a page without one, the standard name of that code. The result is a short line such as:

```text
API Error: 502 Bad Gateway
```